Where does Anthropic learn the token URL? A developer at a museum-collections database has been hunting for a place to type it in so that Claude agents can reach the catalog's MCP server.

With workload authorization grants in Claude Managed Agents (beta, by request), Anthropic discovers the token endpoint from the metadata that MCP authorization defines. A grant is the short-lived JWT that Anthropic exchanges there for an access token. The developer adds these values to the authorization server metadata, alongside whatever is already listed:

```json
{
  "grant_types_supported": ["urn:ietf:params:oauth:grant-type:jwt-bearer"],
  "authorization_grant_profiles_supported": ["urn:ietf:params:oauth:grant-profile:wag"]
}
```

The `grant_types_supported` value is needed. The `authorization_grant_profiles_supported` value is optional and advertises support for these grants. Order matters in the protected resource metadata: when it names several authorization servers, Anthropic picks the first.